# How to change a skill's visibility in Claude Code without editing it

Some skills live in files you'd rather leave alone, such as a `SKILL.md` checked into a shared project repo. The `skillOverrides` setting in Claude Code controls visibility from your settings, so the skill's frontmatter stays unchanged.

**Using the menu**

1. Run `/skills`.
2. Highlight the skill.
3. Press `Space` until the state you want appears.
4. Press `Esc`. Claude Code saves the choice to `.claude/settings.local.json`.

**Choosing a state**

| Value | What Claude sees listed | Shown in the `/` menu |
| :- | :- | :- |
| `"on"` | Name and description | Yes |
| `"name-only"` | Name only | Yes |
| `"user-invocable-only"` | Nothing | Yes |
| `"off"` | Nothing | No |

The menu shortens one label: `"user-invocable-only"` appears there as `user-only`.

**Writing the setting by hand**

Keys are skill names, and each value is one of the four states above. This example reduces `legacy-context` to its name and switches `deploy` off completely:

```json
{
  "skillOverrides": {
    "legacy-context": "name-only",
    "deploy": "off"
  }
}
```

Only the skills you want to change need an entry, since Claude Code treats any skill missing from `skillOverrides` as `"on"`.

**When this method doesn't apply**

Skills belonging to plugins installed from a marketplace are unaffected by `skillOverrides`. Use `/plugin` to manage those.